A general contractor spoke with his tile supplier a couple of days ago while standing on a noisy job site. Now he can't remember what was said about delivery, and he isn't sure whether the conversation was recorded.

He can turn to `call-recap`, a skill in the RingCentral plugin for Claude. It finds a specific recent call and recaps it with three things: AI notes, transcript excerpts, and whether the call was recorded. The notes and excerpts speak to his first question, and the recording status settles his second. The search has a defined scope. The skill looks in the call history of the authenticated RingEX Phone user, meaning the person who is signed in, and it uses that user's own history. Because the contractor took the call himself, it falls within that scope.